**Q: In Manual mode in the Claude tab, if the provider thinks a shell command is risky, will Claude show me a prompt so I can approve it anyway?**

You won't get a prompt. In Claude Desktop on 3P version 19.39161.1 or later, Manual-mode sessions in the Claude tab ask the inference provider, such as Google Cloud's Agent Platform, to review Claude's shell commands. When that review flags a command, the command doesn't run, and Claude doesn't ask the user. A flagged command is handled differently from a command that gets no verdict at all, where your `builtinToolPolicy` setting decides what happens.